# Two routes for changing tools around a Claude compaction

An agent using Claude compaction (beta header `compact-2026-09-04`) on a model with preserved thinking, for example `claude-fable-5-2`, sometimes needs a different tool set. Kept thinking means thinking blocks in turns that follow the compaction block. Both routes below protect it, in different ways.

| | Route A: edit the parameter | Route B: append to `messages` |
|---|---|---|
| Touches `system` or `tools` | Yes | No |
| Preparation | Compact the whole conversation so no turns are kept | None to those parameters |
| When the change goes in | On the request after that compaction | As a new entry appended to `messages` |
| Covers instructions too | Yes, through `system` | Yes |

Skipping the preparation in Route A does not get the block rejected. The API accepts it with other `system` or `tools` values, or on another model that supports on-demand compaction, but kept thinking can become invalid.

Route B has a consequence at the next compaction. A mid-conversation system message (a `role: "system"` entry in `messages`) that falls among the summarized turns is summarized like any other. Its text instructions stop applying, and so does its per-message effort level. Tool changes are the part that can carry over, in three steps:

1. Include the beta header `inline-tools-2026-09-15` on the compaction request, so the returned block lists the changes in `tool_changes`.
2. Return the block without modification.
3. Repeat that header on all requests containing the block.

The API then applies the recorded changes each time the block is sent. A block lacking `tool_changes` raises no objection, yet nothing is applied, and the agent has to state its tool changes again.